The adversarial reviewers in the Claude Code Migration Kit's 00b judge-setup prompt are two reviewers, working in separate contexts on disjoint batches, who check tests that were rewritten to run against both old and new code. They look for weakened assertions: a loosened tolerance, a dropped field, or an `assert truthy` where the original checked an exact value. Every weakening they confirm against the original test is treated as a bug in the rewrite, not in the reviewer. The response is to fix the harness and resample.